**Five familiar words with narrower meanings in Claude Platform OAuth**

Engineers who arrive from other identity systems already have meanings for most OAuth vocabulary. Claude Platform OAuth, a Beta Service whose endpoints and parameters can change, defines several words in its own way, and those definitions hold only within Claude Platform OAuth.

**Identity provider.** Because the approval page lives at `auth.claude.com`, a newcomer may guess that Anthropic fills this role. It never does. The identity provider is a service inside your own infrastructure. It signs short-lived JWTs for your back end and publishes the matching public keys as a JSON Web Key Set (JWKS). Anthropic accepts JWTs signed with those keys after your organization registers the provider in Workload Identity Federation, a Claude Console feature.

**Claude organization.** This is an organization account with Anthropic, and more than one is in play. Your company holds one, and every customer that links its organization for billing holds its own.

**OAuth app.** The term names a registration rather than your running software. It sits in your Claude organization and tells `auth.claude.com` which product is asking. It carries a client ID, a name, a logo, a homepage, and redirect URIs.

**Administrator.** Two roles qualify. A member of a Claude organization with the Admin role is an administrator, and so is a member with the Billing role.

**Service account.** No person stands behind this account, which belongs to your Claude organization. One of them has a specific job: your app's operator service account is the identity that your back end authenticates as when it bills a customer.